**How to Build a Feature Test-First in Claude Code**

Test-driven development means writing tests before the code they check. With Claude Code, this order often yields more robust code, because the tests give Claude clear success criteria to work toward. The workflow has four steps. The prompts below are illustrations for a `document_path_to_markdown` tool that turns a document file into markdown.

1. **Show Claude the relevant files.** Pick out the files in your codebase that relate to the feature, and ask Claude to read and analyze them. From these Claude sees how your code is written and which existing functionality it can reuse.

   ```
   > Read the math.py and document.py files
   ```

2. **Ask for test ideas.** Have Claude brainstorm the test cases that would validate the new feature.

   ```
   > Think of test cases for a document_path_to_markdown tool
   ```

3. **Choose the tests and have them written.** The selection is your part of the work. Pick the most relevant cases from the brainstorm and ask Claude to implement those.

   ```
   > Implement test cases 1, 2 and 4
   ```

4. **Ask for code that passes.** Claude iterates on the implementation until all of the tests pass.

   ```
   > Write code that passes the tests
   ```

When the feature is finished, the follow-up chores can stay in the same conversation. Claude Code handles routine development tasks, including running tests, managing dependencies, and staging and committing changes to git. Asking Claude to stage and commit the work saves you from switching between your editor and your terminal.